Certificates for every internal service at a regional internet provider come from an in-house issuing process. A developer linking Claude to the outage-map tools plans to use those certificates too, and a colleague's checklist tells her to request a short-lived installation token first.

She can strike that item. A Claude Enterprise MCP tunnel that uses your own certificates needs no setup token. That token exists so the tunnel stack's setup component can add, view, and revoke the tunnel's certificate authorities (CAs).

The checklist's maintenance section needs review as well. The standard figures, a 90-day server certificate and a 5-year CA replaced with a new setup token, assume that the setup component created the certificates. With your own certificates the upkeep differs. The connect token is a separate credential, the one that lets a tunnel client connect and receive requests.